pptx-author is a component included in the Meeting Prep Agent plugin in the Claude marketplace. It produces a .pptx file, the PowerPoint file format, on disk. The plugin's listing calls this headless, since the component writes the file instead of driving a live PowerPoint document. It is intended for managed-agent sessions in which no Office app is open.